Two parts of a board-game café's assistant send field definitions to Claude. One gets replies back in a fixed JSON shape. The other lets Claude call a table-reservation tool whose definition has the strict flag turned on. The developer already knows what is cached for the first part and wonders whether the second follows separate rules.

It does not. Strict tool use, meaning `strict: true` on tools, runs through the same grammar pipeline as structured outputs, the Claude Platform feature that makes a response follow a JSON schema. Because the pipeline is shared, the same qualified zero data retention (ZDR) terms cover both. Prompts and Claude's outputs are not stored. Only the JSON schema is cached, for up to 24 hours since last use. Restrictions apply to Covered Models.

For the café assistant, one description of storage behavior fits the formatted replies and the reservation tool alike.